**I set up my first self-hosted worker under a dedicated user account, and sessions with memory stores fail. The log mentions `cannot create the memory store's folder`. What did I miss?**

The host needs a writable mount location. When a self-hosted worker for Claude Managed Agents (beta) logs `cannot create the memory store's folder` together with `the worker host must make this mount path writable`, the user it runs as lacks the ability to create directories under `/mnt/memory`.

Create `/mnt/memory`, then `chown` it to the user that runs the worker. macOS is the exception: a macOS host has its own preparation procedure, which you follow instead of these steps.

A session affected by this failure sits `idle` with a `requires_action` stop reason and no error event. Once the host is fixed, send it a `user.interrupt` event, and the next worker to claim its work retries the mount.